**Connecting OIDC in Claude for Government: when does it take effect?**

*I'm about to hook up OIDC. Presumably it only affects other users at first, and my own admin login carries on as before?*

That assumption is risky. On the Single sign-on step of the Claude for Government setup wizard, you enter your identity provider's details and select **Connect**, and the connection applies to everyone right away, including you. For that reason, select **Test sign-in** before you sign out, so that you have checked the connection while you are still signed in. Administrators do keep the emailed sign-in link as a fallback after single sign-on is connected; it works for addresses at a verified domain.